For Claude Models on Google Cloud (Anthropic managed), data residency is listed as available in the Messages API, where `inference_geo` sets the geography in which inference runs. Supported models are Claude Fable 5.2, Mythos 5.2, Fable 5.1, Mythos 5.1, Fable 5, Mythos 5, Opus 5.6, Opus 5.5, Opus 5, Opus 4.8, Opus 4.7, Opus 4.6, Sonnet 5.6, Sonnet 5.5, Sonnet 5, Sonnet 4.6 and Haiku 5.5. Neither workspace geo (where data is stored at rest) nor the workspace's inference geo settings can be configured on this platform.